A user thinks of a follow-up instruction while the agent in a Claude Managed Agents session is still busy. The client can send it right away: the message joins a queue and is handled in the order received, because both `running` and `idle` sessions accept events. Two stops narrow this rule. At `requires_action` or `budget_reached`, the session accepts only settle events, meaning events that resolve in-progress work and start nothing new. Async tools relax the `requires_action` case, where a `user.message` is then usually accepted as well.